**Blocked in the role, yet still in use**

Sven blocked the CRM connector in the "Support" role of his company's Claude Enterprise organization. A day later, a support lead named Aiko is still pulling customer records through it in her conversations.

Two checks explain this. The first is whether Aiko holds another custom role that grants the connector, because the most permissive grant wins across roles. The conflict warning on the connector row lists the roles that grant it, so Sven can see which one is responsible, then change that role or remove Aiko from the group assigned to it. The second is whether Aiko's role is set to "Custom" in Organization settings > Members. Custom role permissions, blocks included, apply only to members set to "Custom." A member on a built-in role such as User gets permissions from that role instead.